A firmware team builds a debugging agent on Claude Fable 5.2. One engineer opens a ticket titled "upgrade to the stronger restricted model," expecting Claude Mythos 5.2 to bring a larger context window or better results for more money.

The ticket rests on a mistaken premise. Claude Mythos 5.2 offers the same capabilities as Claude Fable 5.2 and shares its specifications and pricing, including the 1M-token context window and the $8 / $40 rates per million input and output tokens. What differs is who can use it: only organizations verified through Anthropic's verification programs, of which the Cyber Verification Program is one example.

If the team's work falls under such a program, there are two ways to request access. The organization can apply to the program that covers its use case, or it can contact its account team.